**Questions and answers: the lifecycle of a browser toolset run**

The browser toolset class is in beta in the Anthropic Python and TypeScript SDKs. It connects Claude's browser use tool to a driver, your subclass of `BetaAbstractBrowserToolset20260801`.

*How does the driver get into the agentic loop?* Give the instance to the tool runner, which runs that loop: `client.beta.messages.tool_runner` in Python, `client.beta.messages.toolRunner` in TypeScript. In this Python example, `MyBrowser`, `backend`, and `url_policy` are your driver, automation wrapper, and URL check:

```python
client = Anthropic()
with MyBrowser(backend, url_policy=url_policy) as browser:
    runner = client.beta.messages.tool_runner(
        model="claude-opus-5-6",
        max_tokens=1024,
        tools=[browser],
        messages=[{"role": "user", "content": "Open example.com"}],
        stream=True,
        run_tools_eagerly=True,
    )
    for stream in runner:
        print(stream.get_final_message())
```

*Can a call begin while Claude is still responding?* Yes, when `run_tools_eagerly=True` accompanies `stream=True`. TypeScript uses `runToolsEagerly: true` with `stream: true`. The runner yields streams, read in Python with `get_final_message()`.

*Where do tabs and changes get reported?* In the state report that every driver needs. Python defines `_browser_state(self, context)`, returning a `BetaBrowserState` with `tabs` and `state_changes`; each tab is a `BetaBrowserStateTabEntryParam`. TypeScript passes a `browserState` function to `super()`, alongside spread options typed `Omit<BetaBrowserToolsetOptions, "browserState">`. Tabs in both languages carry `tab_id`, `title`, `url`, and `active`.

*How does the run end?* Python wraps it in a `with` block, and TypeScript awaits `browser.close()` in `finally`. An overridden `close()` calls the parent first, so the backend shuts down only once no call is using the browser:

```python
def close(self) -> None:
    super().close()
    if not self.backend.closed:
        self.backend.close()
```